**Briefing: how Binder Gauntlet tests a designed binder**

*Context.* Binder Gauntlet's step catalogue (`steps.md` in Anthropic's `anthropics/life-sciences` repository) opens the design-and-screen loop with target preparation (step 0, CPU), backbone generation (step 1, GPU) and sequence design (step 2, light GPU). Candidates are then tested by complex re-prediction (step 3, GPU, the bulk of the time) and by scoring, pose agreement and clustering (step 4, CPU).

*Refolding.* Step 3 takes `sequences/<batch>.fasta`, the target sequence and, for predictors that use one, the target's alignment. One predictor processes one batch per run, treating each candidate as a two-chain complex with the target over *N* seeds. Models and confidence files land in `predictions/<predictor>/<batch>/`. Two or three predictors with different views of the problem are used, drawn from the installed members of ESMFold2, Protenix, AlphaFold2-multimer (through ColabFold), Boltz-2 and Chai-1. One further predictor is kept unused until step 6, the final pass.

*Measurements.* Step 4 reads `predictions/` and `backbones/` and collects four kinds of result:

- ipSAE, the interface score of Dunbrack (2025), is computed by a script from each prediction's aligned-error output.
- ipTM and interface pLDDT are read from the confidence files that the predictors wrote.
- Pose agreement is measured as DockQ or an interface RMSD between the design model and each refold.
- Structural clusters come from running TM-align or US-align all-against-all on the binders.

*Caveat.* A score is not an independent check when the generator optimised each design against the predictor that produced it, because that predictor was part of the objective. The catalogue cites BindCraft with AlphaFold2-multimer, the ESM cookbook recipe with ESMFold2, and mosaic with Boltz-2. In those cases the predictor held back for step 6 should be a different one.